**Q: Testing retries in the Anthropic Ruby SDK: do I have to wait out the delays?**

No. Retry paths in the anthropic-sdk-ruby test suite don't really sleep, because `Kernel#sleep` and `Time.now` honour two thread variables there: `:mock_sleep` for sleeping and `:time_now` for the clock. The repository's CLAUDE.md contributor guide says that whenever a test can retry, it should set the `:mock_sleep` thread variable to an empty array in its `setup` method, using this call:

```ruby
Thread.current.thread_variable_set(:mock_sleep, [])
```